**Briefing: Buying fal Through the Claude Marketplace**

**What is on offer.** fal is a generative media platform, used to create and scale AI applications for image, video, audio and 3D content. Its entry in the Claude Marketplace carries the label "Powered by Claude."

**Where Claude fits.** The Claude-powered component is fal Agent. It is a creative agent built on the fal platform, and it draws on leading generative media models by way of fal's API. fal's listing pitches the agent as an "AI creative partner" for generating, editing and transforming images, videos, audio and 3D assets.

**Repeatable work.** One capability relevant to teams with recurring production is workflow building. fal says that users can automate creative tasks that take several steps, using reusable skills, so that a process runs from the first concepts through to the finished assets. A skill in this sense is something a team can use again in later workflows.

**How purchasing works.** fal is available through the Claude Marketplace. An organization that already has an Anthropic commitment can apply that commitment toward fal. This option depends on having such a commitment in place. The listing invites organizations to contact the team to find the right path for them.

**Summary for approvers.**
- Product: fal, with fal Agent as its Claude-powered creative agent
- Media types: image, video, audio and 3D
- Purchase channel: Claude Marketplace
- Funding option: an existing Anthropic commitment, if the organization has one